`diagnoseAudio` and `diagnoseVideo` are the targeted diagnostics of the Zoom Probe SDK, the third lifecycle step in the probe-sdk skill of the Zoom plugin for Claude. `diagnoseAudio` takes input constraints, output constraints and a duration. `diagnoseVideo` takes constraints and an object holding `rendererType` and `target`.

```js
diagnoseAudio(inputConstraints, outputConstraints, duration)
diagnoseVideo(constraints, { rendererType, target })
```